HIPAA readiness is the Anthropic data handling arrangement meant for organizations that handle protected health information (PHI), and it is the one to use with Claude in Microsoft Foundry for that kind of data. It doesn't have to be paired with legacy zero data retention (Legacy ZDR). An organization that sets up HIPAA readiness has no need to obtain Legacy ZDR as well.